Capturing leads and following up with subscribers who have opted in are the two stated purposes of the Poptin guidance offered in one search optimization plugin on the claude.com marketplace. The guidance is optional. The listing's wording is: "Optional Poptin guidance helps capture leads and follow up with opted-in subscribers." The plugin described there is SEO & GEO & AEO Optimizer - Automations.app.